The infrastructure team at Grace's design-software company has finished its part: a bearer token is stored on their proxy under the id `example-api-token`. Grace, who can manage the whole organization on claude.ai, now has to connect that id to the sessions on their runners.

She is adding a secret reference, a credential whose value stays with the self-hosted Agent Proxy. She goes to **Organization settings > Claude Tag** and opens a bundle that applies to the runners' sessions. Under **What's in it**, she clicks **Add**, chooses **Connector**, and selects **Custom connector**. She sets **Credential type** to **Bearer** and makes sure the **Use secret references from your self-hosted agent proxy** checkbox is selected.

She then enters the id in the **Secret reference** column. If the checkbox is missing, she must not type `secret:<id>` into the value field, where it would be saved as the secret itself.